**Questions and Answers: What the Local Falcon Plugin for Claude Tracks**

**What does the plugin connect?**
It connects Claude to a user's Local Falcon account. The plugin appears in the Claude marketplace as an MCP server for the Local Falcon AI Visibility and local SEO platform, and its purpose is to track how businesses appear across AI search results and traditional map platforms.

**Which AI search platforms does it cover?**
There are five: ChatGPT, Gemini, Grok, Google AI Overviews, and Google AI Mode.

**Which map platforms does it cover?**
On the local search side, the plugin supports Google Maps and Apple Maps. Together with the five AI search platforms, that makes seven supported platforms.

**Can it show change over time?**
Yes. Tracking visibility trends over time is one of the listed capabilities of the Local Falcon MCP server. Two tools serve it: `listLocalFalconTrendReports` and `getLocalFalconTrendReport`.

**Does it look at other businesses?**
It does. The server supports researching competitors, with the stated aim of identifying strategic opportunities.

**From where is visibility measured?**
The server can run geo-grid scans, and a scan of this kind checks a business's visibility from dozens of surrounding coordinates simultaneously.